Claude Code sign-in through Console billing depends on the organization's Claude Code workspace, which Anthropic creates automatically the first time a member signs in to Claude Code with a Claude Console account. Archiving that workspace means members of the organization can no longer sign in to Claude Code through Console billing. As with any Claude Platform workspace, the archiving can't be undone.